# Sizing an upgrade to `anthropic` Python SDK 1.x: no work, mechanical work, real porting

Search hits for raw responses and completions in a 0.x codebase fall into three groups of very different effort. Sorting them first gives a realistic estimate.

## No work

- **`.with_streaming_response` call sites.** This accessor already returned `APIResponse` and `AsyncAPIResponse` in 0.x, so its code is unchanged.
- **Reads through `r.http_response`.** Code such as `r.http_response.json()` or `r.http_response.iter_bytes()` on a raw response keeps working. Version 1.x adds direct access with `r.json()`, `r.iter_bytes()`, `r.iter_text()` and `r.iter_lines()` (on async clients, `await r.json()` and `async for chunk in r.iter_bytes():`), and adopting those forms is optional.

## Mechanical work

`.with_raw_response`, the accessor that returns the HTTP-level response object, changed its return type. Both clients received `LegacyAPIResponse` in 0.x. In 1.x the sync client gets `APIResponse` and the async client gets `AsyncAPIResponse`. Imports and annotations follow:

```python
# 0.x
from anthropic._legacy_response import LegacyAPIResponse

# 1.x
from anthropic import APIResponse, AsyncAPIResponse
```

Each annotation takes the class that matches its client. The call sites that read the body also need edits, since `.text` and `.content` became `.text()` and `.read()`, and async clients await body reads.

## Real porting

Text Completions is the one non-mechanical change in the 0.x to 1.x upgrade. These names no longer exist, on `AnthropicBedrock` included:

- `client.completions.create()`, which called `/v1/complete`
- the `Completion` types
- `anthropic.HUMAN_PROMPT` and `anthropic.AI_PROMPT`

Each such call is rewritten against `client.messages.create()`, with its prompt string split into messages and its output read from `message.content`. A project with no hits for these names skips this group entirely.